`memory_store` is a session resource type in Claude Managed Agents (beta) that attaches only when the session is created. The AddResource endpoint, `POST /v1/sessions/{session_id}/resources`, is for attaching `file` and `github_repository` resources to an existing session, and it cannot add a `memory_store` afterward. A memory store therefore has to be attached as part of CreateSession, `POST /v1/sessions`.